**Reproducing a three-turn bug from the command line. How does `ant` accept a conversation history?**

The `ant` CLI for the Claude Messages API takes it in two ways. One is a YAML body in a heredoc, with `model`, `max_tokens` and a `messages` list of `role` and `content` entries:

```bash
ant messages create <<'YAML'
model: claude-opus-5-6
max_tokens: 1024
messages:
  - role: user
    content: Hello, Claude
  - role: assistant
    content: Hello!
  - role: user
    content: Can you describe LLMs to me?
YAML
```

The other is one `--message` flag per message, in order:

```bash
ant messages create \
  --model claude-opus-5-6 \
  --max-tokens 1024 \
  --message '{role: user, content: "Hello, Claude"}' \
  --message '{role: assistant, content: "Hello!"}' \
  --message '{role: user, content: "Can you describe LLMs to me?"}'
```

End on a `user` message. A final `assistant` message is a prefill, which Claude Opus 5.6 rejects with a 400 error.